**Defending route, maximum dosage and regimen**

For both the study intervention(s) and the control product(s), a trial protocol should give reasons for the starting dose and the rest of the dosing regimen, for the planned maximum dosage, and for the route of administration. In `FDA-Clinical-Protocol-Template.md`, the NIH/FDA template included with the clinical-trial-protocol skill in the anthropics/healthcare GitHub repository, those reasons are written under Section 4.3, Justification for Dose.